After a dependency upgrade, Diego's build stops with a type error in a `switch` statement that handles the reasons a session can exit. He did not touch that file, and he worries that his agent now behaves differently in production.

The cause is a type cleanup in the Claude Agent SDK for TypeScript. Version 0.3.234 removed `bypass_permissions_disabled` from the `ExitReason` type because the value was unused and had never been emitted. TypeScript code with an explicit branch for it gets a compile error on upgrade:

```ts
case 'bypass_permissions_disabled':
```

Diego should delete that `case` branch. Runtime behavior is unaffected, and since the SDK never emitted the value, no session ever ended with that reason. Casting the type to keep the branch would only preserve dead code.